**`/api/v2/incidents` (Datadog API)**

The Datadog incident endpoints under `/api/v2/incidents` are unstable/beta, and their shapes may shift, according to the endpoint reference in the datadog-api skill of Anthropic's claude-tag-plugins repository. `POST /api/v2/incidents` creates an incident with this body:

```
{"data":{"type":"incidents","attributes":{"title","customer_impacted":false,"fields":{"severity":{"type":"dropdown","value":"SEV-3"}}}}}
```

`PATCH /api/v2/incidents/{id}` updates an incident's fields and handles its state transitions.